**One notebook for everyone, or one each?**

Kwame is designing a language-practice agent for thousands of learners. His first sketch keeps everyone's level and favorite topics in a single shared pile of notes, and he wonders how the agent would tell one learner's notes from another's.

Claude Managed Agents offers the memory store for this kind of data. A memory store is a named container for text files, scoped to your workspace. A production deployment typically creates one store per end user and keeps the mapping from user IDs to store IDs in its own database.

For Kwame, that means creating a store for each learner and saving its ID, which starts with `memstore_`, beside the learner's user ID in his own table. When the learner returns, his application looks up the ID and attaches that store to the new session. Memory stores are in public beta, so the API may change.